**Where to find example code for a Claude Code plugin**

Ten complete slash command examples, among them review, test, deploy and docs, come with the command-development skill. Four other skills supply three examples each. Minimal, standard and advanced plugin layouts belong to plugin-structure. Stdio, SSE and HTTP configurations for MCP (Model Context Protocol) servers belong to mcp-integration. Hook scripts for bash, write validation and context loading are in hook-development, and a read-settings hook, a create-settings command and templates are in plugin-settings. All five skills are part of Anthropic's plugin-dev plugin, the Plugin Development Toolkit for Claude Code.